**What the budget stop does to messages and scripts**

The budget, once a Claude Managed Agents (beta) session with async tools reaches it, is a stop with its own handling of messages. Your next message gets a 400 error. A message that the API had accepted just before the cap isn't read right away: it waits at least until you raise the budget or remove it. Scripts are treated differently too. Most stops leave them all open, but at the budget the server itself ends some of them.